**Q: Why is a `gs-project-accounts` address on the EFS allowlist? It doesn't look like Anthropic's.**

It isn't Anthropic's. That address is your project's own Cloud Storage service agent, the account that uses the key encrypting your bucket. For Enterprise Frontier Safeguards (EFS, in beta) customer-owned storage on Google Cloud, an organization with domain-restricted sharing turned on must allow it in addition to Anthropic's seven accounts, which makes eight in total.

The digits are a placeholder for your project's number. In a policy, the entry takes the `serviceAccount:` prefix:

```
serviceAccount:service-123456789012@gs-project-accounts.iam.gserviceaccount.com
```

Replace `123456789012` with the number of the project that holds the bucket.